`BetaMessageBatch` stands in for `MessageBatch`, and `BetaMessageBatchIndividualResponse` stands in for `MessageBatchIndividualResponse`, whenever Claude Java SDK code uses `client.beta().messages().batches()`. That path serves Message Batches, meaning asynchronously processed Messages API requests, that need a beta feature. The first class models the batch as a whole and the second models the response for one request in it.

```java
// non-beta
MessageBatch batch = client.messages().batches().create(params);

// beta
BetaMessageBatch betaBatch = client.beta().messages().batches().create(betaParams);
```

Here `params` and `betaParams` are each a `BatchCreateParams` from the package matching their path.